# Study notes: id_token checks in the Claude apps gateway

When a developer signs in, the identity provider (IdP) returns an id_token, a signed set of claims about the user. The Claude apps gateway validates it, and these fields in the `oidc` block of `gateway.yaml` tune what passes.

| Check | Field | Behavior when unset | When to set it |
| - | - | - | - |
| Signing algorithm | `id_token_signed_response_alg` | Expects `RS256` | The IdP signs with ES256, PS256, or EdDSA |
| Time claims | `clock_skew_seconds` | `0`, which is strict | Host and IdP clocks drift apart |
| Authorized party (`azp`) | `additional_authorized_parties` | No values beyond `client_id` | Keycloak broker and token-exchange flows |
| Email domain | `allowed_email_domains` | Optional check | Guarding against multi-tenant IdP misconfiguration |

Clock drift has a recognizable symptom: "token expired / not yet valid" errors that show up immediately after sign-in. Raising `clock_skew_seconds` above zero makes the gateway tolerate that drift when it validates time claims.

The `azp` list is additive. Entries in `additional_authorized_parties` are accepted beyond the gateway's own `client_id`.

Domain matching in `allowed_email_domains` is case-insensitive, so listing `example.com` also admits a user at `Example.com`, while a token whose email is in an unlisted domain is rejected. A separate rule applies no matter how that field is set: the gateway rejects a token whose `email_verified` claim is explicitly `false`.

```yaml
oidc:
  id_token_signed_response_alg: PS256
  clock_skew_seconds: 30
  allowed_email_domains: [example.com]
```

The value `30` is an example setting and not a default.